Pull requests pile up on one team lead's desk while his newer colleagues wait, and he cannot say why checking their changes takes so long. Anthropic's Satispay case study describes the same pattern. When Fabio Rapposelli joined the Italian payment network as Chief Technology Officer in 2025, the engineering team was weighted toward earlier-career engineers, and the codebase had some legacy services that were hard to maintain. An engineer would pick up a ticket, spend significant time orienting in an unfamiliar service, draft a change and wait for a senior. Senior review had become the bottleneck because it carried three jobs at once: teaching, quality gate and context transfer. Roadmap velocity suffered, and senior time went to enabling others rather than building. This was the situation before Satispay adopted Claude Code.